# Reading one Claude request in Java, statement by statement

Four statements take a Java program from nothing to printed output with the Anthropic Java SDK, the library that connects Java applications to the Claude API.

```java
import com.anthropic.client.AnthropicClient;
import com.anthropic.client.okhttp.AnthropicOkHttpClient;
import com.anthropic.models.messages.Message;
import com.anthropic.models.messages.MessageCreateParams;
import com.anthropic.models.messages.Model;

AnthropicClient client = AnthropicOkHttpClient.fromEnv();

MessageCreateParams params = MessageCreateParams.builder()
    .maxTokens(1024L)
    .addUserMessage("Hello, Claude")
    .model(Model.CLAUDE_OPUS_5_6)
    .build();

Message message = client.messages().create(params);

message.content().forEach(contentBlock ->
    contentBlock.text().ifPresent(textBlock -> IO.println(textBlock.text())));
```

**The imports.** The client interface lives in `com.anthropic.client`, the class that creates clients is in `com.anthropic.client.okhttp`, and the three message types share `com.anthropic.models.messages`.

**The client.** `fromEnv()` takes no arguments because it looks outside the code. It reads the system properties `anthropic.apiKey`, `anthropic.authToken` and `anthropic.baseUrl`, or the environment variables `ANTHROPIC_API_KEY`, `ANTHROPIC_AUTH_TOKEN` and `ANTHROPIC_BASE_URL`.

**The parameters.** Here the SDK's builder pattern is visible: `builder()` starts the chain, each call sets one part of the request, and `build()` finishes it. The token limit is the `long` literal `1024L`, and the model is the constant `Model.CLAUDE_OPUS_5_6`.

**The call.** Passing `params` to `client.messages().create` sends the request and returns a `Message`. This example is synchronous. The SDK supports asynchronous operation as well.

**The output.** A `Message` holds content blocks, not one string. Calling `text()` on a block gives an optional text block, so `ifPresent` prints only when that block has one. `IO.println()` belongs to the JDK 25 style of the example, and earlier JDKs use `System.out.println(...)`.